Late each evening, a sports-recap site sweeps its unfinished match analyses out of the live system and into a bulk job. Its Go code sets a backup-model option and a speed option on every live call.

Those two options block the sweep. With Resumable Messages on the Claude API (beta header `resumption-2026-10-08`), a paused turn continues from a token, but a turn that sets `fallbacks` or `speed` can't move to a Message Batch. Either field is enough. In the Go and C# SDKs they are named `Fallbacks` and `Speed`.

The site should finish these `claude-opus-5-6` turns on `/v1/messages`, where they paused. Turns without either field are also best left in place, because moving any turn between `/v1/messages` and a batch might fail with `resumption_token_unusable`. The general rule is to resume a turn on the endpoint where it paused.